Vents, misters and shade cloth in a commercial greenhouse are all operated by tools that a Claude agent can call. The grower's last messages discussed opening the roof vents, and the engineer worries that a nightly cleanup of the chat history might set the motors running.

On-demand compaction cannot cause that. In this beta feature of the Claude API, a request with `"compaction": {"type": "summarize"}` and the `compact-2026-09-04` header yields only a summary block. The summarization call reads the tool definitions it is given and executes none of them. The engineer should leave the vent tool in the request, since tools are meant to match the rest of the conversation.

Two related rules apply. If the last `assistant` turn ends in a tool call, its tool results must be sent first, or the API rejects the request. A `tool_choice` of type `any` or `tool` is rejected too.